**Which HTTP method does stateless MCP use?**

POST carries all Model Context Protocol (MCP) communication over HTTP in the protocol version described by SEP-2575 ("Make MCP Stateless", Final, created 2025-06-18). Even the long-lived notification channel opens this way, through a `subscriptions/listen` request sent via `POST`. What disappears is the GET endpoint that Streamable HTTP had used for messages from server to client. SEP-2575 does not reflect protocol changes made after it was finalized, and the current specification's changelog lists those.